Olumide's company already runs its contract-summary agents on Claude Opus 5. He has read that showing agents a running clock makes them finish sooner, and he wonders whether to expect that on his model.

He should measure it himself. The Claude Cookbook recipe "Multi-agent teams under latency pressure and budgets", published September 18, 2026, called latency incentives a newly emerging way to steer Claude. These incentives pair a shared elapsed-time clock with either a time-matters sentence or a time budget. The Python notebook defaults to `claude-fable-5-1`. The approach has not been fully tested on Claude Opus 5 and earlier models, so the effect may vary when the model changes. The model for every agent comes from the `COOKBOOK_MODEL` environment variable:

```python
MODEL = os.environ.get("COOKBOOK_MODEL", "claude-fable-5-1")
```

Setting that variable before running the notebook switches the lead and all helpers together.